A freelance developer has inherited a Linux video app with no comments, and three unfamiliar class names turn up in the code that deals with pictures, shared screens and monitors. He wants to know what each one stands for before changing anything. All three belong to the "Canvas & Actions" category of the Zoom Video SDK for Linux, as listed in the API reference of the Zoom plugin, a partner-built Claude plugin for Zoom integrations.

`IZoomVideoSDKCanvas` is the video/share canvas, so one class covers both video and shared content. `IZoomVideoSDKShareAction` is the share action. `IMonitorListBuilder` is the monitor list builder, and it is the only one of the three without the `IZoomVideoSDK` prefix, which makes it easy to overlook as part of the SDK. He can label each use in the code with these descriptions.